Flat-fee pricing is hurting a genealogy lookup service: its Claude Fable 5 browsing agent answers routine questions reliably, but occasional runs cost several times the average. An orchestrator, a model that delegates work to a worker model, fits routine work with such a long cost tail.

On 10 BrowseComp problems, a Claude Fable 5 orchestrator with one Claude Sonnet 5 worker averaged $6.45 USD per run against $11.99 USD for Claude Fable 5 alone. The 90th percentile was $12 against $33, and the most expensive run $42 against $84.

The result has limits. The 10 problems were chosen because both configurations had already solved them, the delegated runs are those same selection runs, and delegated figures carry a measurement band of about 20%. The service should trial the pairing on questions it already answers well and compare average, 90th-percentile and worst-case cost.